A Team or Enterprise organization that connects Claude Code to its self-hosted GitHub Enterprise Server instance gets cloud sessions and automated code reviews, but one MCP integration is left out because it cannot work with such instances. The excluded piece is the GitHub MCP server, which is unsupported for GitHub Enterprise Server.